**A script quit while the agent was waiting for approval (Claude Managed Agents, Ruby)**

A Ruby script streams a Claude Managed Agents (beta) session, sees it go idle, and exits, although a tool call still needed a decision. The script treated idleness as completion. An idle session can be in either of two positions: waiting on the client, or stopped for some other reason. The event's stop reason separates them, and the Ruby SDK exposes it as `event.stop_reason.type` on the `session.status_idle` event. Stay connected when it equals `:requires_action`, and leave otherwise.

```ruby
stream.each do |event|
  case event.type
  in :"session.status_idle"
    break unless event.stop_reason.type == :requires_action # waiting on you
  else
    # other event types
  end
end
```